Halfway through a Friday afternoon, the engineer behind a ski-resort concierge bot runs `ant auth login --profile research` to look at a sister company's Claude API organization. Her next `terraform plan` stops with an error before it shows any changes, though she edited no files.

The likely cause is the login itself. Each `ant auth login` makes its profile the active one. In Anthropic's Terraform provider, the default block (the one with no alias and no `profile` argument) uses the active profile unless an environment variable comes earlier in the credential lookup order. That block now holds the research profile, which belongs to a different organization, so the provider halts before any plan or apply.

She restores the earlier profile with one command and plans again:

```bash
ant profile activate default
```